Twelve signing algorithms, in four groups of three, are supported for token endpoint authentication in the beta feature signing in with Claude:

- `RS256`, `RS384`, `RS512`
- `PS256`, `PS384`, `PS512`
- `ES256`, `ES384`, `ES512`
- `ML-DSA-44`, `ML-DSA-65`, `ML-DSA-87`

The discovery document publishes them under `token_endpoint_auth_signing_alg_values_supported`. The authentication methods themselves are `none`, `client_secret_post` and `private_key_jwt`, which appear under `token_endpoint_auth_methods_supported`.